**Availability of the Admin API for project tags**

The Admin API for project tags, which includes the Update Project Tags method (`POST /v1/organizations/apps/projects/{claude_project_id}/tags`), is a beta feature offered to eligible Claude Enterprise organizations. Eligibility has a second level as well: inside an organization that has access, not every project can have tags. An integration built on Update Project Tags therefore depends both on the organization's access to the beta and on the specific project being one that can carry tags.